**Starting a multi-turn conversation in the V2 session API**

A conversation with several exchanges on TypeScript Agent SDK 0.2.x begins with a fresh session object that persists context from one turn to the next. In the experimental V2 session API, that object is an `SDKSession`, and the function that makes a new one from an options object with `model` is `unstable_v2_createSession`:

```typescript
import { unstable_v2_createSession } from "@anthropic-ai/claude-agent-sdk";

const session = unstable_v2_createSession({
  model: "claude-opus-4-7"
});
```

Options beyond `model` are also supported. V2 is no longer supported: release 0.3.142 took this function out of the package, and `query()` is the migration target.